Sports editors wait too long for match recaps from a newsroom tool that has been tuned around Claude Opus 5, and the developer would rather pay for speed than change models. Fast mode exists for Claude Opus 5, with conditions. It is a research preview on the first-party Claude API, priced at $10 / $50, and Messages API requests need the beta value `fast-mode-2026-02-01`.

These terms are specific to Claude Opus 5. On Claude Opus 5.5, fast mode is priced at $8 / $40 and takes no beta flag, so settings and cost estimates shouldn't be copied from one model to the other. Location matters as well: for Claude Opus 5 the option exists only on the Claude API, so the newsroom tool has to send these requests there.